**Q: First week as a junior dev, and I've been asked to request access from our Azure admin so I can use Claude in Microsoft Foundry. What exactly do I ask for?**

Ask for an Azure role-based access control (RBAC) role on the Foundry resource, such as **Foundry User** or **Cognitive Services User**. The resource is the Foundry object that holds security and billing configuration. Two more things are required: an active Azure subscription and access to the Foundry portal at https://ai.azure.com/.

The Azure CLI is optional. It is handy if you want to get Microsoft Entra ID tokens from a terminal, which you do with this command:

```bash
az account get-access-token
```